Managed Agents support for effort, the setting that decides how many tokens Claude spends when responding, is listed on four platforms: the Claude API, Amazon Bedrock, Claude Platform on AWS and Claude Models on Google Cloud (Anthropic managed). Four others list effort for the Messages API only: Amazon Bedrock (bedrock-runtime), Claude Models on Google Cloud (Google managed), Microsoft Foundry (hosted on Anthropic) and Microsoft Foundry (hosted on Azure). The supported models vary by platform.